**Do Code tab sessions in Claude Desktop expire after 30 days?**

*I assumed everything gets wiped at 30 days, but I still see months-old sessions from the Code tab. What's the rule?*

Those transcripts follow a separate rule. For sessions you started or last continued in Claude Desktop's Code tab, Claude Code keeps the transcripts at any age by default, rather than deleting them at `cleanupPeriodDays` (30 days by default). If you want an age limit, use the `desktopSessionCleanupPeriodDays` setting, and check its version requirement first.

Your organization's configuration can override this. When it requires deletion, Claude Code ignores any limit and removes these transcripts after `cleanupPeriodDays`. Two examples: `cleanupPeriodDays` from managed settings is in effect, or the HIPAA configuration applies to your sessions.